**Q: A teammate left the company last week, and one of our API keys now gets a 400 from the Claude Messages API. Could those two things be connected?**

They can be, if the key belongs to the Claude Code workspace. Look at `error.details.error_code` in the response from `POST /v1/messages`. The value `claude_code_key_creator_not_member`, sent with HTTP status 400, means two things are true: the API key belongs to the Claude Code workspace, and the user who created it is no longer a member.

The membership in question covers both levels. The error appears when the key's creator has left the organization, and also when that person is no longer a member of the Claude Code workspace itself.